Continuous Scanning is the part of Claude Security that reacts to new code. When new commits land, Claude Security runs an efficient scan and surfaces any new findings so that they can be remediated quickly. Claude Security is the capability built into Claude that watches codebases for security vulnerabilities, and it is available in beta for users on Enterprise plans.